# Worked example: readying a host behind a forward proxy for an MCP tunnel

Priya's company is on Claude Enterprise and wants an internal inventory MCP server available as a connector through an MCP tunnel. She plans a Docker Compose deployment on a Linux VM. The company network has a forward proxy, and the organization has an IP allowlist.

**The VM.** Priya compares what is installed with what the deployment needs.

| Requirement | Her VM | Action |
| --- | --- | --- |
| Docker Compose 2.24 or later | 2.20 | Upgrade |
| cosign 3 or later | Missing | Install |
| OpenSSL 3 | Present | None |
| User with Docker and `sudo` access | Present | None |

**The network.** She asks for firewall rules that allow DNS and outbound connections on TCP 443 to the required hostnames. An allowlist needs the egress address of the deployment or of its forward proxy, and an Owner adds it, so Priya sends an Owner the forward proxy's address. She sets up the forward proxy first, ahead of the tunnel steps. She could skip that only if she had already done it for this install, or if she were adding a host, which copies the first host's files.

**The server.** The inventory server uses Streamable HTTP but accepts unauthenticated calls. Servers reached through the tunnel must require OAuth, so its maintainers add that and check it against the limits for MCP servers.

**The images.** Priya built images for the forward proxy on one release, but will now install a different one. She has to build them again on the release that she verifies. Anthropic's release workflow signs the Helm chart, `tunnel-gateway` (the proxy) and `tunnel-client`, and she checks those signatures with cosign before installing, because Docker, Helm and Argo CD don't.